**Any way to tell whether Claude overwrote an existing file or made a brand-new one in the code execution container?**

Check `is_file_update`. Claude writes a file through the `text_editor_code_execution` sub-tool with the `create` command, passing a path and the text:

```json
{"command": "create", "path": "new_file.txt", "file_text": "Hello, World!"}
```

The result content has the type `text_editor_code_execution_create_result`, and its `is_file_update` field reports whether the file already existed:

```json
{
  "type": "text_editor_code_execution_create_result",
  "is_file_update": false
}
```

A value of `false` tells you that nothing was at `new_file.txt` before the call. The path and the text that Claude wrote sit in the `input` of the preceding `server_tool_use` block, so read both blocks to learn which file was written and whether it was new.